Original authorship sent to Anthropic on purpose, to become part of or to document a product that Anthropic owns or manages, falls under a defined term even when it only modifies or adds to an existing work. The products concerned are termed the "Work," and the material intentionally submitted for them is a "Contribution" in version 2.2 of the Individual Contributor License Agreement for Claude for Financial Advisors.